**Converting a string message so that Claude can cache it**

A user message written in Python as `{"role": "user", "content": "Hi there!"}` cannot take a cache breakpoint, because Claude's prompt caching attaches breakpoints to blocks and this message holds only a string. To mark the message for caching, rewrite `content` as a list containing a text block and add `cache_control` to that block:

```python
user_message = {"role": "user", "content": [
    {"type": "text", "text": "Hi there!",
     "cache_control": {"type": "ephemeral"}}
]}
```

This block-list style is called the longhand form, and the plain string is the shorthand. A greeting this brief would still be too short to be cached.